Section 8.2, "Safety and Other Assessments," is part of the FDA clinical protocol template bundled with the clinical-trial-protocol skill in Anthropic's anthropics/healthcare GitHub repository. The template is a suggested format for Phase 2 and 3 trials run under an FDA Investigational New Drug (IND) or Investigational Device Exemption (IDE) application. Section 8.2 tells protocol writers to list and describe every study procedure and evaluation done to monitor safety and support understanding of the study intervention's safety. It also covers procedures done for other purposes, such as screening, eligibility and enrollment.